Noor's keyword filter sends any ticket containing "error" to engineering, so people who simply cannot log in wait in the wrong queue. She wonders whether an LLM that reads the whole message could separate these cases.

The routing example in the Claude Cookbook recipe "Basic workflows" (December 19, 2024) records such a case. In that Python sample, an LLM call chooses among "billing", "technical", "account" and "product", considering key terms, user intent and urgency level. One test ticket came from John, who kept getting an 'invalid password' error for an hour and urgently needed to submit a report by end of day. In the published sample output, the ticket went to "account" rather than "technical". The printed reasoning said that while technical aspects might be involved, the primary concern was restoring account access.

That result is one recorded run of a sample implementation, which is not production code.